Five tool calls made one after another, each answered by the application with a tool result, mean at least six requests to the Claude API. All of them belong to one assistant turn, which lasts until Claude delivers its full response. The limit on each request starts fresh with the next one, so nothing in it bounds the total across the six. That per-request limit is `max_tokens`. With thinking and tool use, it should be read as a control on one request only.